Shippo, a shipping plugin in the Claude marketplace, lets a user compare live shipping rates and then pick the cheapest or the best option. Its listing also says that users can buy and print labels. Both domestic and international labels are covered, and customs declarations are included in what the plugin handles.